**Q: My onboarding script treats zero results from a Claude Tag lookup as "this channel has no record anywhere." Reasonable?**

That conclusion is too broad. When you filter List Slack Channels by `slack_workspace_id` and `slack_channel_id`, or List Slack Workspaces by `slack_workspace_id`, an empty list says only that nothing is set up under the IDs that you sent. "Set up" means that Claude Tag has a settings record. The exception to handle is Slack Enterprise Grid: a channel shared with the whole Grid might be stored under the Grid's ID, so a lookup under one workspace's ID can come back empty. For such channels, consider the Grid's ID before deciding. The Claude Tag API is a beta limited to Claude Enterprise organizations.